**Why secret references differ between Cloud Run and GKE for Claude apps gateway**

Mounting multiple secrets into a single directory isn't possible on Cloud Run. The Google Cloud example for Claude apps gateway works around that by mounting just the config file and injecting the JWT secret, OIDC client secret and Postgres URL into the environment, so `gateway.yaml` names them `${GATEWAY_JWT_SECRET}`, `${OIDC_CLIENT_SECRET}` and `${GATEWAY_POSTGRES_URL}`. The GKE track delivers secrets as files through the Secret Manager CSI driver, and the matching references are `${file:/secrets/jwt-secret}`, `${file:/secrets/oidc-client-secret}` and `${file:/secrets/postgres-url}`.